For schema work through Claude, the available tool names include `describe_table_schema`, `compare_database_schema`, `get_database_tables` and `inspect_database`. For migrations there is `complete_database_migration`, and for queries there are `explain_sql_statement` and `complete_query_tuning`. This group of seven is part of the tool list published for the Neon connector, the Claude marketplace entry for managing Neon projects with natural language commands.